**What v1.24012.0 is the threshold for**

An outdated desktop app is one reason Claude can run an iOS app without any simulator view appearing. Version v1.24012.0 of Claude Desktop is the lowest that qualifies. To get current, choose **Claude > Check for Updates…** from the menu, and then restart the app. This minimum applies to the iOS Simulator pane in Claude Code Desktop, which is in public beta on macOS.